MCP authorization is one of three requirements for an MCP server that agents in Claude Managed Agents reach through workload authorization grants (short-lived agent-identity JWTs, in beta and available by request). The server implements MCP authorization, it uses the streamable HTTP transport, and it has a public `https` URL on the default port. All three conditions apply together.